**Q: I'm new to Anthropic's Go library. How do I create a user profile, and how do I see the ones that already exist?**

Both operations live on `client.UserProfiles` in the Anthropic Go SDK (anthropic-sdk-go), and both use the /v1/user_profiles path. To create a profile, call `client.UserProfiles.New` with a context and an `anthropic.UserProfileNewParams` value. It sends a POST request and returns `*anthropic.UserProfile`. To see existing profiles, call `client.UserProfiles.List` with a context and an `anthropic.UserProfileListParams` value. That one sends a GET request and returns a paginated `*pagination.PageCursor[anthropic.UserProfile]`. Neither method takes an ID argument, and each returns an error as its second value.

```go
// client is your SDK client
// newParams is an anthropic.UserProfileNewParams
profile, err := client.UserProfiles.New(ctx, newParams)

// listParams is an anthropic.UserProfileListParams
page, err := client.UserProfiles.List(ctx, listParams)
```